A video producer imported a claude.ai project into Claude Desktop on third-party (3P), the mode that uses her studio's own inference provider. It arrived as a duplicate of a project she already had, and she attached a folder of scripts to it before noticing. She wants one project, without losing that attachment.

**Merge into existing** covers this case under one condition. The merge moves the imported chats and sessions into the existing project and removes the duplicate, and the folders that she attached to the duplicate move too, if they're outside the **Projects** folder of her Claude files folder.

Before merging, she checks where the scripts folder is stored. If it's outside that **Projects** folder, the attachment moves to her existing project with the merge.